**Hi all! I've been scanning Claude's reply text for words like "done" to decide whether my agent should keep going. It feels fragile. Is there a proper signal?**

Yes, read `stop_reason` on the Claude API response. A value of `"tool_use"` means Claude has requested one or more tools: run them, append the results to the conversation and call the API again. Once `stop_reason` holds any other value, the loop ends. In Python, where `collect_results` is your own function that runs the tools and returns `tool_result` blocks:

```python
while response.stop_reason == "tool_use":
    tool_results = collect_results(response.content)
    messages.append({"role": "assistant", "content": response.content})
    messages.append({"role": "user", "content": tool_results})
    response = client.messages.create(
        model="claude-opus-5-6",
        max_tokens=1024,
        tools=tools,
        messages=messages,
    )
```

After the loop exits, take the final answer from the response's text block.